**When `git clone` fails inside a corporate launcher's sandbox**

Failures of `git clone`, `git init`, `git worktree add`, and `git remote add` in a Claude Desktop on 3P Code session on macOS are the expected cost of protecting a repository's Git configuration. Commands that Claude runs share Claude Code's access, so the organization's launcher profile should block them from moving `.git` and from writing `.git/hooks` or `.git/config`, as Claude Code's built-in sandbox does (that sandbox denies additional paths there as well). These denials belong in the launcher's `sandbox-exec` profile, matched by pattern and not by a single full path.